An active model in the Opus line illustrates the output of the Claude API's beta Get a Model endpoint (`GET /v1/models/{model_id}`). In the example 200 response, the `lifecycle` field reads `active` and the `line` field reads `opus`. The name in `display_name` is "Claude Opus 5.5", written with spaces and a dot, while the `id` field carries the hyphenated identifier `claude-opus-5-5`.